`permission_policy` appears in two different places inside the `tools` array of `POST /v1/agents` in Claude Managed Agents (beta `managed-agents-2026-04-01`, raw HTTP). The built-in `agent_toolset_20260401` toolset nests it under `default_config` and switches single tools on or off through `configs`. A `custom` tool, one that you define, holds it directly on its own object. Both kinds can share one array.

```json
"tools": [
  {
    "type": "agent_toolset_20260401",
    "default_config": { "permission_policy": { "type": "auto" } },
    "configs": [
      { "name": "web_fetch", "enabled": false },
      { "name": "web_search", "enabled": false }
    ]
  },
  {
    "type": "custom",
    "name": "run_linter",
    "description": "Run the project linter on a file",
    "input_schema": {
      "type": "object",
      "properties": { "file_path": { "type": "string", "description": "Path to lint" } },
      "required": ["file_path"]
    },
    "permission_policy": { "type": "auto" }
  }
]
```

Under `auto`, a call can pause for approval. Enable `web_fetch` or `web_search` only when the job needs the web.